`GET /v1/organizations/rbac_groups/{rbac_group_id}/members` lists the members of a Claude Enterprise group through the Admin API, oldest first. It requires the `read:rbac_groups` scope on the Enterprise Admin API key. Every entry has `type: "rbac_group_member"`, `rbac_group_id`, `user_id`, `email` and `created_at`. In the Python SDK, iterate over `client.beta.organization.rbac_groups.members.list`:

```python
client = anthropic.Anthropic()

members = client.beta.organization.rbac_groups.members.list(
    "rbac_group_01UvWxYzAbCdEfGhIjKlMn", limit=100
)

for member in members:
    print(f"{member.user_id}: {member.email}")
```